Some applications boot before the user has picked a project folder. With the TypeScript Agent SDK, such an application can still have a Claude Code process waiting: it creates a spare at boot and binds it to a session once the folder is chosen. The prompt and `cwd` go to `spare.claim()`, and the spare itself comes from `prewarm()`, which is alpha and needs SDK v0.3.282 or later.

```typescript
import { prewarm } from "@anthropic-ai/claude-agent-sdk";

// At boot, folder unknown
const spare = await prewarm({ options: { maxTurns: 3 } });

// When the session starts
const claimedQuery = spare.claim({
  prompt: "What files are here?",
  options: { cwd: "/path/to/project" },
});
for await (const message of claimedQuery) console.log(message);
```